**Where to host a server that receives Zoom webhooks**

A developer who wants to run the server on their own machines can combine Nginx, Node.js and Let's Encrypt. Someone who prefers serverless hosting can pair API Gateway with an AWS Lambda function, or write serverless functions for Vercel or Netlify. Heroku is a further choice, deployed with `git push heroku main`. Counting Vercel and Netlify as one entry, these are the four deployment options named in the partner-built Zoom plugin's webhook server example.